**Q: Why would a Claude Managed Agents session keep its transcript around? Isn't it just requests and responses?**

A Managed Agents session is a stateful resource, so its transcript persists. It stays until you delete it, which makes removal a step you take yourself.

This ties in with how the feature relates to zero data retention (ZDR). Managed Agents, currently in beta under the header `managed-agents-2026-04-01`, is not eligible for ZDR. There is a single exception: self-hosted Managed Agents under Legacy ZDR. Both parts of that condition matter, since the exception covers the self-hosted form under Legacy ZDR specifically. Any other Managed Agents setup should be treated as not ZDR-eligible.